A marketing team wants its meeting-summary tool extended to cover product-launch webinars. The developer assigned to it inspects the incoming payload for a webinar-specific identifier, finds none, and wonders whether the event is malformed.

Nothing is missing. Zoom RTMS, which streams Zoom media to apps, gives webinar payloads the same `meeting_uuid` field that meetings have, and not a `webinar_uuid`. The RTMS troubleshooting guide in the partner-built Zoom plugin, part of Anthropic's knowledge-work-plugins repository, calls this "a common gotcha" and states that the signature, connection flow and protocol are identical to meetings. Her existing signing code applies unchanged, with the webinar's `meeting_uuid` as the middle value:

```javascript
const message = `${clientId},${meetingUuid},${streamId}`;
const signature = crypto.createHmac('sha256', clientSecret)
  .update(message)
  .digest('hex');
```